To get a term structure of credit spreads in the LSEG Financial Analytics Plugin, a user searches by country and issuer type, such as Corporate, Sovereign or Agency, and then calculates the curve with `credit_curve` (placeholder `~~credit-curves`). Breakeven inflation rates and real yields follow a similar path: search by country or currency, then calculate. The LFA MCP Server tool for that job, grouped with `interest_rate_curve` under `~~ir-curves`, is `inflation_curve`.